Limiting a helper to safe operations like read-only access, running several helpers at once on different aspects of a job, and offloading work so the main conversation stays focused are three needs that arise in Claude Code and the Claude Agent SDK. A fourth is specializing in tasks such as security audits, test generation or code review. Anthropic's March 5, 2026 guide "Skills explained" recommends subagents, assistants with their own context windows and tool permissions, for all four.